`SANDBOX_CREATE_ARGS` is the environment variable through which the NVIDIA OpenShell quickstart for Claude Managed Agents passes flags to `openshell sandbox create`. By default the quickstart sets no resource limits, so this variable is how you add them:

```sh
SANDBOX_CREATE_ARGS="--cpu 2 --memory 4Gi" ./start.sh
```

There is a caveat for one host setup. Rootless Docker without cgroup delegation accepts both the `--cpu` and `--memory` flags yet enforces neither of them.